**Found a `tool_reference` block in my conversation history. Bad sign for caching?**

*It showed up after Claude used tool search. I'm worried it means my tool list got rewritten and the cached prompt is gone.*

That block is what keeps your cache intact. Tools marked with `defer_loading` are called deferred tools, and they are left out of the system-prompt prefix. Once Claude discovers one through the tool search tool, its definition is appended inline to the conversation history as a `tool_reference` block. Nothing in the prefix changes, so the cached prefix is preserved instead of being invalidated. Modifying the tool definitions in your request is a different case: that change invalidates the entire cache, covering tools, system and messages.